Accepting the terms is not the signal to carry on with setup when you plan to offer Enterprise Frontier Safeguards (EFS) on Claude Platform on AWS or Claude Models on Google Cloud (Anthropic managed). Wait for a confirmation that your organization is able to offer EFS to its customers, and hold off on the rest of the work until it arrives. Both that confirmation and the list of steps still to complete come from your Anthropic account team.